A cloud engineer at a property listings firm wants to see her company the way a stranger probing it from outside would, and she has no budget for building a new tool.

Two resources already exist, according to a practical tip in Anthropic's "Preparing your security program for AI-accelerated offense." The first is internet-wide scan indexes, which are publicly searchable. Querying one for the firm's own IP ranges and domains shows her what an attacker's reconnaissance sees.

The second covers cloud assets. Anthropic names three native inventory tools, AWS Config, Azure Resource Graph, and GCP Asset Inventory, and says that "the work is in querying them." Both steps serve Anthropic's recommendation to keep a current inventory of every internet-facing host, service, and API endpoint that is at least as accurate as the automated reconnaissance attackers can run.